**Why event N may not carry its own cursor**

An MCP server can deliver event N by webhook while an earlier event is still waiting in its retry queue. In that case the payload does not yet contain `cursor_N`, which appears only once all earlier positions are acknowledged or abandoned. Deciding this takes a per-subscription record of where each in-flight event sits upstream and whether it was acknowledged. A restart wipes that in-memory, TTL-scoped record, and a client refresh restores it. This is the cursor watermark computation that the MCP Events Extension (SEP-3415, created 2026-10-05) expects server SDKs to implement.